**How do I look up the ID of Anthropic's built-in slide deck skill for Managed Agents? I expected some long `skill_...` string.**

For a pre-built Anthropic skill, the ID is simply the skill's name. In the agent's `skills` array, set `type` to `"anthropic"` and `skill_id` to the name, which is `"pptx"` for PowerPoint. The other common document skills follow the same pattern: `"xlsx"` for Excel, `"docx"` for Word and `"pdf"` for PDF. In Python:

```python
skills=[
    {"type": "anthropic", "skill_id": "pptx"},
    {"type": "anthropic", "skill_id": "pdf"},
]
```

Pass that list to `client.beta.agents.create` when you define the Claude Managed Agents agent (beta `managed-agents-2026-04-01`). IDs that look like `skill_abc123` belong to custom skills, the ones your organization creates through the Skills API.